`allowManagedDomainsOnly` is a `bool` key, `False` by default, in the Python Agent SDK's `SandboxNetworkConfig` type for sandbox network settings. It works only in managed settings. Set there, it makes Claude Code ignore `allowedDomains` entries and `WebFetch(domain:...)` allow rules that come from non-managed settings sources. Although the key is part of the SDK type, passing it through SDK options does nothing.

```python
from claude_agent_sdk import ClaudeAgentOptions

# No effect: this key is honored only in managed settings
options = ClaudeAgentOptions(
    sandbox={"enabled": True, "network": {"allowManagedDomainsOnly": True}}
)
```